**What's the smallest working Managed Agents setup in Go?**

With Anthropic's Go SDK, Claude Managed Agents (under `client.Beta`) takes two calls once you have an environment. First, `client.Beta.Agents.New` creates an agent, a reusable and versioned object. Second, `client.Beta.Sessions.New` starts a session that points at that agent and the existing environment. Each call returns a result and an `err`, so check both errors.

```go
agent, err := client.Beta.Agents.New(ctx, anthropic.BetaAgentNewParams{
    Name:  "Coding Assistant",
    Model: anthropic.BetaManagedAgentsModelConfigParams{ID: "claude-opus-5-6"},
})
if err != nil {
    panic(err)
}

session, err := client.Beta.Sessions.New(ctx, anthropic.BetaSessionNewParams{
    Agent:         anthropic.BetaSessionNewParamsAgentUnion{OfString: anthropic.String(agent.ID)},
    EnvironmentID: environment.ID,
})
if err != nil {
    panic(err)
}
fmt.Println(session.ID)
```

In production, create the agent during setup and store its ID. Only session creation belongs in the request path.